**Covering `git log` on `main` with varying options**

To match `git log --oneline main` and `git log -5 main` with one Claude Code permission rule, keep the subcommand and the branch literal and put a wildcard where the options go. The wildcard accepts any text, so `git log --output=<file> main` is included too. Two nearby commands stay outside: `git push origin main`, which has a different subcommand, and `git log main`, which has no options in the middle. The rule with this reach is `Bash(git log * main)`.